**The `file` resource in a Claude Managed Agents session**

A `file` entry in a session's `resources[]` array mounts a previously uploaded file into a Claude Managed Agents session, which is one running agent instance with its own sandbox state. The entry names the upload by `file_id` and gives a `mount_path`:

```
{type:"file", file_id, mount_path}
```

The mounted file appears under `/mnt/session/uploads/` and is read-only there. A session can take at most 500 files.